**`entitiesType` and the query that triggers a TRES export**

Each TRES Finance report has an `entitiesType`, and that value decides which GraphQL query triggers its export. LEDGER uses `transaction`. ASSETS, BALANCE and HISTORICAL_BALANCE use `organizationBalance`. ACCOUNTS and GENERAL use `internalAccount`. STAKING_DATA uses `stakingYieldRecord`, AUDIT_LOG uses `auditLog`, and LOGIN_HISTORY uses `loginHistoryExport`. The tres-report-create skill for Claude Code runs the query with the MCP `execute` tool, validating it first with `validate_query` if unsure. One exception in the skill: Cost Basis Inventory, though typed BALANCE, is triggered via `transaction`.